**Q: If people use my GPLv3 program over a network, that counts as giving it to them under the license's definitions, doesn't it?**

Not by itself. The GNU General Public License version 3, reproduced for FFmpeg 7.0.2 in the third-party notices of anthropics/skills, uses the term "convey" for any propagation that enables other parties to make or receive copies. It adds: "Mere interaction with a user through a computer network, with no transfer of a copy, is not conveying." The broader term, "propagate", means doing anything with a work that, without permission, would make you directly or secondarily liable for infringement under applicable copyright law, except executing it on a computer or modifying a private copy. Propagation includes copying, distribution and making available to the public.